**`javascript_exec` (Claude beta browser toolset)**

`javascript_exec` is an action in the browser toolset of the Claude beta Messages API. It executes the JavaScript held in its `text` field in the page context and returns the value of the last expression. The code has access to the DOM, `window` and page variables. It should be written as the expression to evaluate and must not use `return`. An optional `tab_id` is also accepted.

```json
{
  "type": "tool_use",
  "id": "call_1",
  "name": "javascript_exec",
  "toolset_name": "browser",
  "input": { "text": "1 + 2" }
}
```